**Surely the Anthropic SDK only emits spans for `messages.create`?**

*That's the only span I've seen so far. Our new app mostly sends events to Managed Agents sessions, so I figured I'd wrap those calls in spans by hand.*

The SDK's OpenTelemetry support is broader than that. It can emit a span for each request that it sends, and an event sent to a Managed Agents session is one of those requests. Register your tracer provider before the first call, and your application's exporter sends the spans to your observability platform.

What the agent does within the session, such as its model requests, belongs to API tracing. SDK tracing for Managed Agents is listed for the Claude API, Claude Platform on AWS, and Claude Models on Google Cloud (Anthropic managed).